**Can a custom command cross from one Zoom Video SDK session to another?**

A participant in one Zoom Video SDK for Web session cannot signal a participant in a different session over the SDK's custom signaling feature. Sender and receiver have to share a single session, according to the video-sdk/web skill in the Zoom plugin of Anthropic's knowledge-work-plugins repository. The skill describes this limit with the term "session-scoped", and the feature it applies to is the command channel.